The `app_deauthorized` event, which Zoom sends as a webhook when a user removes an app, comes with two requirements in the zoom-oauth skill of the partner-built Zoom plugin for Claude. The app must delete all associated user data after receiving the event, and it must verify the webhook signature. Verification uses the secret token; the verification token was deprecated in October 2023.